`env` in Claude Code managed settings is merged per variable across the admin sources, which rank as remote settings first, MDM or OS-level policies second, and managed settings files third. Each variable comes from the highest-priority source that defines it, so lower sources fill in whatever the higher ones leave unset. A few variables are exceptions and follow their own rules. The per-variable merge requires Claude Code v2.1.223 or later.